The fields `base_model_ref`, `document_ref` and `document_integrity` in a geometry estimate, and `base_model` with a `document_ref` per variant in a variant manifest, hold the record of a run that adapted an existing CAD model. The first set belongs to path B of `rfq-to-quote` and the second to `design-space-explore`. Recorded are the starting model's reference and version, the copy's reference, every parameter change from old value to new, how regeneration went, the two integrity lists and the untouched check, as step 8 of `adapt-prior-model.md` in Claude for Manufacturing requires.